A security lead at a large company has more reported weaknesses than his team can look into, rank and fix, and he asks whether AI agents can take on part of that cycle. Cogent works on this problem. Anthropic's guide "The Founder's Playbook: Building an AI-Native Startup" describes it as an applied AI lab that builds agents to automate critical enterprise security tasks. Claude serves as the reasoning layer for those agents. They automate three kinds of work, investigation, prioritization and remediation, and they do so across the full vulnerability lifecycle. Cogent appears among the guide's founder stories of companies building on Claude.